**If I link our cloud account under the wrong Anthropic organization, can I reassign it afterward in settings?**

There's no self-service fix. You can't move a linked cloud account to another organization yourself, and you'd have to contact your account team or Anthropic support. Check before you begin: the Verification Portal shows the current organization's name at the bottom of its sidebar, and clicking the name lets you select another one. One caution about switching applies to companies that offer Enterprise Frontier Safeguards (EFS) to customers. They shouldn't switch to their internal organization until it's linked to the organization serving customers, because doing so can block that link.